Connections to the K-12 tools teachers already work with, state standards with high-quality curricula beneath them, and teaching skills are among the Claude capabilities that Anthropic provides for K-12 educators. School staff receive them as well as educators, at no charge, after their qualifying U.S. school or district has completed its setup of Claude for Teachers.